A support engineer on call sees two different failures from an internal service that talks to Zoom, one with status 401 and one with status 500, and has to explain the difference. The service uses the `tokenCheck` middleware from the Zoom plugin's Server-to-Server OAuth with Redis example, in Anthropic's knowledge-work-plugins repository. Both of these middleware responses arise when no token is cached and it tries to get one.

If the result of `getToken()` contains an `error`, the middleware returns HTTP 401:

```javascript
return res.status(401).json({
  message: `Authentication failed: ${error.message}`
});
```

If getting the token or caching it with `setToken` throws an exception, it returns HTTP 500:

```javascript
return res.status(500).json({
  message: 'Token generation failed',
  error: err.message
});
```

A 500 can therefore come from the request to Zoom or from the write to Redis. He reads the `error` field of the response to see the exception's message.